Stored multiagent settings that vanish after an update to a Claude Managed Agents (beta) agent can often be traced to something that overwrote them. Check whether the request gave the `multiagent` block a different type, which swaps out the entire block. Check next whether a member such as `workflows` arrived with a `type` unlike the stored one, which swaps out that member completely. Finally, a `predefined_agents` list in the request takes the place of the old list and isn't added to it. These three are the replacing cases of `agents.update()`.